The hillclimb renderer, invoked as `render.render(state)`, is the part of the Claude API skill's eval report tooling that turns a state dict into `report.html`. Its one demand concerns shape: the dict must match the hillclimb state schema (v2). Where the numbers were produced, and which code assembled them, makes no difference to it. A minimal dict holding only the three required top-level fields, `metrics`, `variants` and `examples`, renders fine, and the renderer hides whatever optional data is absent.